# Review comments on a draft staff policy for Claude Enterprise

The draft belongs to an organization that has applied the HIPAA configuration, the setting that brings Claude Code (local mode) and Cowork (local mode) under its Business Associate Agreement (BAA) with Anthropic.

> "Any session on your own computer is local mode."

Too broad. Local mode is a session on a member's own computer in one of three places: Claude Code in the terminal, Claude Code in the Code tab of Claude Desktop, or Cowork in Claude Desktop.

> "Uncovered features stay off unless an Owner enables them."

Incorrect. The Claude Code extensions for VS Code and JetBrains and local MCP servers are not covered, and they are available with no Owner action. The policy should tell members to keep protected health information (PHI) out of anything that is both Available and Not covered.

> "Claude Code through Microsoft Foundry is fine for PHI."

Remove this line. Claude Code is available through Amazon Bedrock, Google Cloud's Agent Platform and Microsoft Foundry, but those sessions run without the HIPAA configuration and aren't covered. Claude Code (local mode) is covered only when it connects directly to Anthropic.

> "We have to permit every Covered feature."

Covered means only that the BAA applies. The organization itself decides whether to allow a feature such as bypass permissions mode.

> "Claude for Microsoft 365 is fully covered."

Revise. It is available to use, but some features are in beta and fall outside the BAA. Administrators who enable it are responsible for ensuring that their workforce uses it in compliance with applicable legal obligations.